**`MessageParam` and `BetaMessageParam` in the Claude API C# SDK v13**

`MessageParam` and its beta counterpart `BetaMessageParam` were classes with settable `Role` and `Content` in v12 of the `Anthropic` package. In v13 (API version `2026-10-21`), each is a union of three classes for the user, assistant, and system roles. The `Role` enums in `Anthropic.Models.Messages` and `Anthropic.Models.Beta.Messages` no longer exist. Name the role's class and delete `Role`; the class converts to the union implicitly.

```csharp
// Before
Messages = [new() { Role = Role.User, Content = "Hello, Claude" }],

// After
Messages = [new UserMessageParam { Content = "Hello, Claude" }],
```

`new UserMessageParam("Hello, Claude")` is accepted as well.